A general counsel at a logistics firm has ten minutes before a board call. His team's comparison of a changed regulation against company policy is on his screen, and he wants to know where the document says what can happen next, and whether the software has already chosen for him.

The place to look is the end. The policy-diff skill, part of the regulatory-legal plugin in Anthropic's claude-for-legal repository, compares a regulatory change with an indexed policy library. It tells Claude to finish its output with a next-steps decision tree, a set of options for what to do now. The tree follows the `## Outputs` section of the plugin's CLAUDE.md configuration file.

Nothing has been chosen on his behalf. The skill puts the division of labor in one sentence: "The tree is the output; the lawyer picks." Claude lays out the branches, and the general counsel decides which one to take.